# Rolling out a change to a Claude Managed Agents agent

In Claude Managed Agents (beta), an agent is a versioned configuration that sessions run from. Changing an existing agent means calling `agents.update()`. When the update changes the agent, the result is a new version under the same agent ID. Whether the change reaches real work depends on how each consumer refers to the agent, so check all four cases below.

1. **New sessions with no pinned version.** These use the new version, and you have nothing further to do.
2. **Sessions that already exist.** Each one keeps the version it started with. To see the new behavior, create a new session.
3. **Application code that pins a version.** Edit the pin to name the new version. Until you do, sessions created by that code continue on the old one.
4. **Other agents that list this agent.** An entry in another agent's `subagents.predefined_agents` or `workflows.predefined_agents` stays at its listed version. To move it, update the agent that holds the list and send the list again, naming either the new version or no version.

One common reason for an update involves dynamic workflows, where the agent writes a workflow whose phases hand work to other agents, each in its own thread. Suppose one rule has to reach every one of those agents. Put the rule in the agent's system prompt along with the instruction "state this to every agent word for word", and apply the edit with `agents.update()`. After a run in a session that uses the new version, search the workflow the agent wrote for the rule's words to confirm that the rule was passed on.